`claude -p` had its exit status changed in Claude Code 2.1.346. With text or JSON output, it now exits with status 1 when a skill or a custom command can't build its prompt. One such case is when the shell command of the skill or custom command fails. Before this release, the exit status in that situation was 0.